Omar, a product designer, finished the icon export he promised a teammate, yet it appeared again in this week's reminder. He has a Slack channel with only himself and Claude Tag (Claude in Slack), and he scheduled a Monday sweep there: a recurring message asking Claude to list what he said he'd do and to keep listing each item until he marks it with a ✅.

Under that instruction, the Monday post shows every commitment in the channel that isn't done yet. The way to clear an item is the reaction: once Omar reacts ✅ to a commitment he has finished, it drops off the list. Everything else returns the following Monday. After he adds the checkmark for the icon export, next week's post leaves it out and still shows the usability notes he owes.